Anthropic-held client credentials (`oauth_anthropic_creds`) are open to a Claude connector listing under either label, **Community** or **Verified**. The limit lies in the server address. The credentials, an OAuth client ID and secret that the developer enters in the developer portal, are tied to exact server URLs. They therefore can't be used with a URL pattern, the option in which each customer enters their own URL.